**Why a plugin that worked yesterday stopped loading**

Mei, a data engineer, opens Claude Code on Monday and a plugin she installed months ago is gone. Running `/plugin` shows `Marketplace "<name>" is not in the allowed marketplace list`. Her administrator has added marketplace rules to managed settings, and Claude Code checks them at two points.

The `strictKnownMarketplaces` allowlist and `blockedMarketplaces` blocklist apply before anything downloads: when a user adds a marketplace (a catalog of plugins) and on every install, update, refresh, and auto-update. They apply again at session start, when Claude Code rechecks plugins already installed from marketplaces. That second check caught Mei's plugin. The other error she could have seen in `/plugin` is `Marketplace "<name>" is blocked by enterprise policy`.